`skillScanningEnabled` decides what happens to a memory note when its safety check can't complete in Claude Desktop 20.12914.0 or later on third-party (3P). Before Claude saves a note in the Claude tab, a Claude model on the organization's inference provider checks it for planted instructions, such as ones from a web page. Each check sends the whole note to the provider and counts toward the user's token limit. A note that fails isn't saved. If the check doesn't finish within 10 seconds or the provider answers with an error, Claude saves the note anyway, unless `skillScanningEnabled` is `true`.